The action hint in Claude Code's `AWS authentication failed` error changes in one specific Amazon Bedrock case. When Bedrock's 403 says you don't have access to the model with the specified model ID, the hint tells you to enable that model for your account and region in the Amazon Bedrock console. This replaces the usual hint, which suggests refreshing credentials and then checking AWS permissions and model access. The leading phrase `AWS authentication failed` stays the same.